An older script at a travel agency drafts itinerary emails through raw HTTP calls to the Claude API, passing its secret in the `x-api-key` header. A new maintainer is moving the script to an access token obtained through Workload Identity Federation, and she plans to drop the token into the same header.

That plan needs changing, because access tokens don't go in `x-api-key`. The header holds a Developer API key, and it is an optional, legacy fallback for `Authorization`. Her access token belongs here:

```
Authorization: Bearer <token>
```

While the script still uses a Developer API key, it can keep `x-api-key`, in which case `Authorization` isn't required. The key is also accepted as the `Bearer` value in `Authorization`, so she can move to that header before swapping credentials.